**Two response shapes, one dispatcher**

All the calls for a request can reach a Claude API client in a single turn in two forms: as separate `tool_use` blocks naming tools such as `get_weather` and `get_time`, or as one block that wraps them. Either is possible once a wrapper meta-tool is on offer. Client code should therefore check each block's tool name, dispatch ordinary names normally, and unpack the `invocations` array whenever the name is the wrapper's. In the Claude Cookbook pattern from March 5, 2025, that name is `batch_tool`.